**How Claude builds a playground with the `playground` skill**

The `playground` skill, part of the playground plugin in Anthropic's claude-plugins-official repository, directs Claude through four steps when it builds a playground, which is a single HTML page with controls, a live preview and a copyable prompt.

1. **Identify the type.** Claude works out from the user's request which kind of playground is wanted.
2. **Load the matching template.** The `templates/` folder holds six of them: `design-playground.md`, `data-explorer.md`, `concept-map.md`, `document-critique.md`, `diff-review.md` and `code-map.md`.
3. **Follow the template.** When the topic does not fit any template cleanly, Claude takes the closest one and adapts it.
4. **Open the result.** After writing the HTML file, Claude launches it in the user's default browser with this command:

```
open <filename>.html
```

What the user sees at that moment is covered by its own requirement. A playground must have sensible defaults so that it looks good on first load, and the skill counts a page that starts empty or broken as the result of having no defaults or presets. Each playground also includes 3-5 named presets. Choosing a preset snaps all of the controls to a cohesive combination at once.

The file that Claude writes carries all of its CSS and JavaScript inline, with no external dependencies.